The agent loop is the core of Claude's computer use tool. It is a cycle with two sides: Claude requests tool actions, and the developer's application runs them and hands back the results. With `computer_toolset_20260801` on the Messages API, a request shows up as a response with a `stop_reason` of `tool_use`, and the application answers in a new `user` message holding one `tool_result` block for each `tool_use` block. The exchange repeats without user input until Claude replies without asking for tools or the application's iteration limit is reached.